In a Claude Code Code Mode session, `hard_deny` and `soft_deny`, the auto mode classifier's prose block rules under `autoMode`, are applied to each piece of code as a whole, before that code runs. For blocking one specific tool call that the code makes, write a `permissions.deny` rule, which is based on tool patterns.